While Claude assembles a set list for a DJ-booking app, the chat pane shows its commentary, but the side panel meant to show the playlist request stays blank. The code reads only `event.delta.text`.

A streaming tool runner in the TypeScript SDK (`client.beta.messages.toolRunner` with `stream: true`) delivers both kinds of content in `content_block_delta` events. A `text_delta` holds prose in `event.delta.text`. An `input_json_delta` holds a fragment of tool input in `event.delta.partial_json`.

```typescript
for await (const messageStream of runner) {
  for await (const event of messageStream) {
    if (event.type !== "content_block_delta") continue;
    if (event.delta.type === "text_delta") chat.append(event.delta.text);
    if (event.delta.type === "input_json_delta") panel.append(event.delta.partial_json);
  }
}
```

Here `chat` and `panel` are the app's own display objects. The fragments arrive immediately when the tool has `eager_input_streaming: true`. Without that setting, the API buffers each tool-input parameter, and `input_json_delta` arrives in one burst at the end.